Servers that still run on their earlier settings can hide a broken configuration in a Kubernetes deployment of self-hosted Claude Managed Agents. If replacements fail to start after you apply new settings, the existing servers keep the previous settings only until they restart. Treat a failure from `kubectl -n cma-server rollout status deployment -l anthropic.com/role=server --timeout=5m` as something to correct immediately.